**Q: Does the `multiagent` block also hold the coordinator's own tools? I want my Claude Managed Agents lead to have the standard toolset but no web access tools.**

No. A coordinator in Claude Managed Agents (beta) declares its own tools in `tools`, a separate argument from `multiagent`, which configures delegation. In a Python `client.beta.agents.create()` call:

```python
tools=[{"type": "agent_toolset_20260401",
        "default_config": {"permission_policy": {"type": "auto"}},
        "configs": [{"name": n, "enabled": False} for n in ("web_fetch", "web_search")]}],
```

This grants the agent toolset, `agent_toolset_20260401`, with an `auto` permission policy as the default. The `configs` list then sets `enabled` to `False` for both web tools, `web_fetch` and `web_search`. Stored agents on the roster take their tools from their own configs, while inline agents, the ones a coordinator defines itself, run with all of the coordinator's tools.